**Which text speaks for the developer in a Managed Agents permission check?**

When the server evaluates a Claude Managed Agents tool call under the `auto` policy, it assesses what the session contains without taking orders from it. Two kinds of text are nevertheless read as the developer's intent, and they can turn a likely denial into an allowed call, although certain calls remain high-risk whatever is written. End-user words forwarded through these channels get the same reading. The channels are `user.message` events and the description in a `user.define_outcome` event.